A publishing startup tags manuscripts overnight with Claude Haiku 5.5 through the Batch API, the asynchronous option at a 50 percent discount. Short stories cost very little, but full novels cost far more per token, and the developer suspects a billing error.

The charges follow from how Claude Haiku 5.5 is priced, which is by prompt length. Batch prices per million tokens:

| Prompt length | Input | Output |
| --- | --- | --- |
| Up to 100,000 tokens | $0.05 | $0.25 |
| Over 100,000 tokens | $0.25 | $1.25 |

A novel that pushes the prompt past 100,000 tokens pays five times the lower rate on both input and output. Each request is priced on its own, and prompt length counts all input tokens, including cache reads and cache writes. If tagging works chapter by chapter, requests of up to 100,000 tokens stay at $0.05 and $0.25.